**Q: Could someone give me a curl command that shows where a federation rule is enabled? I'd like to try it from the shell first.**

This calls the Claude API's List Federation Rule Workspaces endpoint:

```bash
curl https://api.anthropic.com/v1/organizations/federation_rules/$FEDERATION_RULE_ID/workspaces \
    -H 'anthropic-version: 2026-10-21' \
    -H "Authorization: Bearer $ANTHROPIC_API_KEY"
```

Set `FEDERATION_RULE_ID` to the ID of the rule. Despite its name, the `ANTHROPIC_API_KEY` variable has to hold an OAuth access token with the `org:admin` scope here, because the endpoint does not accept Admin API keys. Such a token comes from `ant auth login --scope org:admin` or from a workload identity federation rule. The reply lists the rule's explicit per-workspace enablements in a single response.